**Shift+Enter in Claude Code over SSH. Supported?**

It depends on the terminal. Claude Code 2.1.269 improved keyboard support over SSH and in terminals that it doesn't recognize. The condition is that the terminal answers the kitty keyboard query, a check for that style of keyboard support. Terminals that answer it get Shift+Enter and Ctrl+Shift shortcuts as of that release. The examples named for 2.1.269 are foot and Alacritty 0.16+, meaning Alacritty version 0.16 or later. Those two are examples only: the deciding factor is whether the terminal responds to the query.